# Worked example: submitting a Managed Agents notebook to the Claude Cookbooks

Suppose Alice is adding `data_analyst_agent.ipynb` to anthropics/claude-cookbooks. The notebook creates a Managed Agent, an agent defined through `client.beta.agents.create`.

**Branch.** The repository names feature branches `<your-name>/<feature-description>`, so she begins with:

```bash
git checkout -b alice/add-data-analyst-agent
```

**Tag.** CONTRIBUTING.md asks for an `anthropic_cookbook` metadata tag on every `agents.create` call, so that the maintainers can see which cookbooks people run. To build the value, Alice writes the notebook filename in kebab-case (words joined by hyphens), which turns `data_analyst_agent.ipynb` into `data-analyst-agent`, and puts `claude-cookbooks/` in front:

```python
agent = client.beta.agents.create(
    name="cookbook-data-analyst",
    metadata={"anthropic_cookbook": "claude-cookbooks/data-analyst-agent"},
    ...
)
```

She checks the spelling by eye. Only lowercase letters, digits and hyphens are allowed, and a value in any other shape is ignored for attribution without any error. Her `sessions.create` calls stay unchanged, since sessions inherit the tag from their agent.

**Commit.** Messages follow the conventional commit format `<type>(<scope>): <subject>`, where the type is one of feat, fix, docs, style, refactor, test, chore or ci. A new notebook counts as a new feature, as in the repository's example `feat(skills): add text-to-sql notebook`. Commits are atomic, with one logical change each, a clear message and an issue reference when one applies.

```bash
git commit -m "feat(skills): add data analyst agent notebook"
```

**Push and open the pull request**, either with the command below or through the GitHub web interface:

```bash
git push -u origin alice/add-data-analyst-agent
gh pr create
```